**Keeping an unattended Claude Code session from stalling on a prompt**

By default, a tool call that needs approval makes Claude Code prompt you, and the session waits for an answer. If no one will be around to respond, Claude Code v2.1.319 and later can refuse such calls and carry on with the turn. The switch for this is `permissions.denyInsteadOfPrompting`, a Boolean that you set to `true` in user settings, managed settings, or `--settings`.